**Q: First prompt in the "Building with the Claude API" eval example. How elaborate is it?**

It is very short. The version 1 prompt in the prompt evaluation example of Claude Academy's "Building with the Claude API" course is a Python f-string with one instruction and one placeholder:

```python
prompt = f"""
Please provide a solution to the following task:
{task}
"""
```

The `{task}` placeholder receives a task description, such as one from the evaluation dataset, which is the list of inputs used to test the prompt. The goal in this example is clean Python, JSON or regular expression output for AWS use cases, with no explanations, headers or footers. Version 1 mentions none of those requirements. It is the starting prompt whose performance the test data is meant to show.